**Checking a Claude Fable 5.2 response for a classifier decline, in two steps**

Handling a decline takes two reads of the response, in order. The first answers whether Claude Fable 5.2's safety classifiers turned the request down, which is the case when the Claude API returns `stop_reason: "refusal"`. The second answers what sort of refusal occurred. Code doing this second read has to allow for `null`, the value given when no named category matches. The field that holds this answer is `stop_details.category`.